**503 and unlisted 403 messages: no new setup token**

503 and certain 403 responses during MCP tunnel setup in Claude Enterprise aren't solved by a new setup token. After a 503, run setup again later with the same token. After a 403 whose message is neither `Permission denied` nor `Tunnel management API is not enabled`, check each restriction that your organization uses. If the IP allowlist or Tenant Restrictions is involved, apply the fixes for `HTTP 403 Forbidden`.